**Covering the main cases and the tricky ones**

A tweet classifier built on Claude will face the everyday inputs that matter most, along with awkward ones like sarcasm that might trip up the model. The sample input/output pairs in its prompt should reflect both groups. That is the rule for choosing examples: make them representative of the most important use cases, and add corner cases as well.